**Q: What do I need in place before writing any Zoom Meeting SDK code?**

Three prerequisites are listed by the `build-zoom-meeting-sdk-app` skill, the Meeting SDK reference in the partner-built Zoom plugin in anthropics/knowledge-work-plugins:

- A Zoom app with Meeting SDK credentials.
- An SDK Key and Secret from Marketplace.
- A platform-specific development environment: Web, Android, iOS, macOS, Unreal, Electron, Linux or Windows.

The key and the secret play different parts in the skill's web examples. The SDK Key is passed to the join call as `sdkKey`, while the SDK Secret signs the meeting signature on a server and must never be exposed in client code.